**Troubleshooting: 4xx errors on Linked billing user profile calls**

Claude Platform OAuth is a beta service. In its Linked billing feature, an app's back end makes two calls on a customer's user profile: the status check, `GET /v1/user_profiles/{id}`, which tells whether the customer is linked, and the unlink endpoint, `POST /v1/user_profiles/{id}/unlink`. Both are made as the app's operator service account, with an access token from Workload Identity Federation. The `oauth_app_id` parameter carries the app's client ID.

*Symptom: `400`.* Look at `oauth_app_id` first. Either call rejects a value that isn't in the form of a client ID. The unlink endpoint also answers `400` when `oauth_app_id` is absent. On the status check, a `400` has one more possible cause: the request has no beta header.

*Symptom: `401`.* The causes are identical for both calls. The credential wasn't sent, it's invalid, or the federation rule behind it doesn't grant the `workspace:developer` scope.

*Symptom: `403`.* Compare the caller with the app named in `oauth_app_id`. Both calls refuse anyone other than that app's operator service account. They also refuse the correct account when its token is limited to one session.

*Symptom: `404`.* On either call, the user profile might not exist, so check the stored `uprof_…` ID. If the call was an unlink and the ID is right, check the headers. The unlink endpoint responds to a missing beta header with `404`, unlike the status check, which responds with `400`. The unlink request needs `anthropic-beta: user-profiles-search-2026-08-30`.